**What caveats should I footnote when citing the Sonnet 5.5 costs from September 24, 2026?**

Three things. First, the pricing: Anthropic applied $2 USD per million input tokens, $10 USD per million output tokens and $0.10 USD per million cache-read tokens to the token counts recorded for each run. The $0.10 is Claude Sonnet 5.5's current cache-read price, not the $0.20 USD it launched with, and cache-read prices differ by model.

Second, the model build: those runs were made on a pre-release build of Claude Sonnet 5.5. Third, attribution: no attempt in those runs was answered by a fallback model, so no other model's responses are mixed into the results.